**What kinds of starting material can Claude Slides turn into a presentation?**

Three common starting points work. One is a document or notes, for example: "Turn the attached strategy memo into a 10-slide deck for Thursday's leadership review." Another is data held in a connected tool, such as asking Claude to pull Q3 revenue, new customers and churn from your CRM and make a quarterly review deck with one chart per slide. The third is a deck you already have: attach last quarter's board update, tell Claude to use it as the pattern, and have it rebuilt with the Q3 numbers from a spreadsheet, flagging any slide where the story changed direction.